One codebase, several customers, several clouds: a vendor sells an agent that updates irrigation schedules in farm-management desktop software, and it maintains a lookup table of which desktop-control definition to send where. The vendor is standardizing on Claude Fable 5.2 and Claude Mythos 5.2.

For these two models the table can shrink to a single row. Computer use, the client-side tool through which Claude works a desktop with screenshots, mouse and keyboard, has a current form called the computer toolset. Both models take it wherever computer use is offered, including Claude Platform on AWS for Claude Fable 5.2:

```python
tools=[{"type": "computer_toolset_20260801"}]
```

The earlier `computer_20251124` tool cannot fill that role, because both models reject it everywhere except Amazon Bedrock. They reject `computer_20250124` on every platform.